The `keep` value in tool-result clearing on the Claude API sets how many recent tool uses hold on to their results when clearing fires. Tool-result clearing drops old, re-fetchable results while preserving the record that each call happened. Only the last `keep` tool uses before the clearing retain their results; earlier results are replaced with placeholders. Any tool call made in the turn of the clearing or afterward is not affected by that clearing.